The job options passed to `recordingQueue.add` in the Zoom plugin's Recording Download Pipeline example give each Zoom recording job three attempts with exponential backoff and a `delay` of 5000. `recordingQueue` is a Bull queue, so these are job-level retries. They sit on top of the separate retries that the `async-retry` package performs inside `downloadWithRetry`, the function each job runs.

```javascript
await recordingQueue.add(
  { file, meetingUuid: uuid, topic },
  { attempts: 3, backoff: { type: 'exponential', delay: 5000 }}
);
```